**Q: I've been treating element references like "ref_7" in the Claude beta Messages API browser tools as short-lived, good for one tab and useless after the page changes. Am I being too cautious?**

Your reading matches how they are defined. `BetaBrowserRefTarget` identifies an element on the page with `type: "ref"` and a string `ref`, such as "ref_7", returned by a prior `read_page` or `find` result. Two limits apply. References are scoped to the tab that produced them, and they become stale after navigation or a major re-render. The trigger on the rendering side is a major re-render specifically, alongside any navigation.

```json
{ "type": "ref", "ref": "ref_7" }
```